**Google Cloud shows up twice in the platform list for Claude Opus 4.6. Do the two variants need different model IDs?**

They share one. Claude Models on Google Cloud (Google managed) and Claude Models on Google Cloud (Anthropic managed) both identify the model as:

```
claude-opus-4-6
```

That same plain ID works on three more platforms: the Claude API, Claude Platform on AWS, and Microsoft Foundry. In total, five of the six platforms that offer Claude Opus 4.6 use it. The one exception is Amazon Bedrock (`bedrock-runtime`), where the ID is the Bedrock-style `global.anthropic.claude-opus-4-6-v1`. Note that Claude Platform on AWS and Amazon Bedrock are separate platforms, and only the former takes `claude-opus-4-6`.